**What actually comes in the Facebook Ads by Markifact plugin? Is it just a single connector?**

There is more than the connector. The Claude marketplace listing for Facebook Ads by Markifact shows three items under "What's included." The first is Markifact, a connector that connects to `api.markifact.com`. The other two are components named `facebook-ads` and `getting-started`. The `facebook-ads` component covers work with Facebook Ads through Markifact, and `getting-started` covers onboarding and guidance on the plugin's workflow.